"Book me a tuning" is a typical message to a piano technician's scheduling assistant. The booking function needs a date, and customers often leave it out. The developer would like a follow-up question in that case, and she is choosing a model for tool use on the Claude API.

Claude Opus, the family that includes Claude Opus 5.6 (`claude-opus-5-6`), fits that preference. When a user's prompt lacks the information to fill all of a tool's required parameters, Claude Opus is much more likely to recognize that one is missing and ask for it. She lists the date under `required` in the tool's `input_schema`, the definition of its arguments.

The tendency is no promise. This behavior is not guaranteed, especially for more ambiguous prompts and for less capable models, so her application should still be ready for a call containing a date the customer never gave.